**So at Pacific Community Ventures, Claude decides who gets a loan?**

No. Sachi Shenoy, Chief Data Officer of Pacific Community Ventures (PCV), said in June 2026 that Claude comes in on the qualitative side of lending. Many applicants have sparse financials and no credit history, and underwriters rely most on what they learn in conversation. PCV uses Claude to pull the qualitative signals out of an application and quantify them so they can feed PCV's financial model. That model augments the underwriters' decisions and never replaces the human, Shenoy said. In her words, "These are decisions about a person, not a credit score, and that judgment has to stay with our underwriters."